Ravi runs a Claude Code session that coordinates several background subagents. While the main session waits on them, the clock and git branch in his bottom bar freeze, even though the subagents are changing the repository.

The bar is the Claude Code status line, and by default its script re-runs only on events such as a new assistant message. Those event-driven triggers can go quiet when the main session is idle, which is exactly his situation. The fix is `refreshInterval`, which also re-runs the command on a fixed timer, keeping time-based or externally sourced segments current:

```json
{
  "statusLine": {
    "type": "command",
    "command": "~/.claude/statusline.sh",
    "refreshInterval": 5
  }
}
```

The value is in seconds, with a minimum of `1`. The timer adds to the event-driven updates and does not replace them.